401, 403 and 404 are three Claude API status codes for access failures, none of them retryable. 401 `authentication_error` means that the API key is invalid or missing. 403 `permission_error` means that the operation is not allowed for this credential. 404 `not_found_error` means that the endpoint is unknown, or that the model is not found or not available to your organization.